**Q: I ran `decode-token` in a self-hosted session expecting a list of claims, and got "this is a proxy session token". Is the command broken?**

That answer is the result you want when your Claude Code runner registers through the self-hosted Agent Proxy, which is in public beta. In a session with no repository, run:

```bash
claude self-hosted-runner decode-token
```

The check passes when it answers `this is a proxy session token` instead of printing claims. This is one of two ways you confirm proxy registration for a runner that doesn't register directly; the other is checking from your own shell that `last_poll_at` in the runner's `/healthz` response shows a time. If the check fails, update every copy of the proxy, check that no device removes headers or query parameters, and replace the runner.